Priya manages desktop software for a logistics firm and wants every employee to move to a newer model, including people who long ago picked their own. She had planned to email everyone with instructions for switching by hand.

With Claude Desktop on third-party (3P), version 20.12914.0 or later, she can skip most of that. The `inferenceModels` key lists the models in the picker, and its first entry is the default. When she moves another model to first place, it overrides users' earlier picks a single time, no later than their next launch of Claude Desktop. After that, anyone can choose a different model again.

Timing matters. If the change lands on a device whose user has not yet started version 20.12914.0, nothing is replaced there. Some picks also survive, such as models in another region and custom-named aliases.